**What sets a subagent's permission mode**

On Claude Code v2.1.212 or later, a subagent launched through the `Agent` tool in the TypeScript Agent SDK gets its permission mode either from the parent session or from the `permissionMode` set in its definition, with the subagent inheritance rules settling which one applies. The individual tool call cannot change that outcome. Passing a value such as `"plan"` or `"acceptEdits"` in the call does nothing on those versions, because the field that holds it, `mode` on `AgentInput`, is deprecated and ignored.